A bakery-supply wholesaler's ordering assistant runs on `claude-sonnet-4-6`, with a trial on `claude-opus-5-5`. The developer is about to make it show the catalog passage behind each answer and fears having to migrate models first.

Citations, the Claude API feature that returns supporting passages from supplied documents, is supported by all active Claude models, including both of these. The supported list includes:

- `claude-fable-5-2`, `claude-fable-5-1`, `claude-fable-5`
- `claude-mythos-5-2`, `claude-mythos-5-1`, `claude-mythos-5`, `claude-mythos-preview`
- `claude-opus-5-6`, `claude-opus-5-5`, `claude-opus-5`, `claude-opus-4-8`, `claude-opus-4-7`, `claude-opus-4-6`, `claude-opus-4-5-20251101`
- `claude-sonnet-5-6`, `claude-sonnet-5-5`, `claude-sonnet-5`, `claude-sonnet-4-6`
- `claude-haiku-5-5`, `claude-haiku-4-5-20251001`

The work is in the request, not the model choice: send the catalog as a document and set `citations.enabled=true` on each document included.